# A pairing session: two 404s from one chat

Two engineers were reading logs from a job that downloads artifacts and tool-generated files through Anthropic's Compliance API.

"This line says `Artifact version not found`, and the next says `Generated file content not found`," the newer one said. "Do we need two handlers?"

Her colleague said that one would do. Both are 404 `not_found_error`, and both mean that the ID, whether `claude_artifact_version_...` or `claude_gen_file_...`, matches nothing readable. He listed the other wordings: `Generated file not found` from the metadata endpoint, `File content not found` from the content endpoint, and `File not found` or `Chat conversation not found` from either generated-file endpoint. The fix is identical for all of them.

"Where do we start?"

"With the chat the ID came from. Call Get chat messages."

The call succeeded, and she took that as a sign that the files should exist. He pointed at `deleted_at`, which had a value. A chat that a user deleted in claude.ai does not return 404, he explained. It stays readable without its message content, and its generated files and artifacts are usually deleted with it, apart from some exceptions. With `deleted_at` populated, or with a `claude_chat_deleted` activity naming the chat, the content is gone, so both IDs could leave the queue.

She asked about the other outcomes. If the lookup itself returns 404, he said, handle it as a chat-not-found error. If the chat is not deleted, check the ID against the `generated_files` and `artifacts` arrays on its messages. A file missing from those arrays might have been deleted on its own.